Three days after a planning call, a nonprofit's program director cannot remember what the group settled on or who agreed to draft the budget. She needs the answer before she writes to her board.

Calendly's listing in the Claude marketplace describes features for looking back at meetings. It says that Calendly in Claude lets users find and summarize meeting recaps, revisit key decisions and action items, and access transcripts, "all without leaving Claude." Each of these matches part of her problem. With Calendly added to Claude, she can ask for the recap of the planning call and a summary of it. She can then ask about the key decisions and action items to see what was settled. If the exact wording matters, the listing names transcript access as well.